# How a Deprecated MCP Feature Leaves the Specification

The Model Context Protocol (MCP) has a Feature Lifecycle and Deprecation policy covering features of its core specification: protocol messages, capabilities, transports, schema types and normative behavioral requirements. Each feature is Active, Deprecated or Removed. This passage covers the step from Deprecated to Removed.

Every deprecation carries a minimum deprecation window, the number of months (at least twelve under the ordinary rule) that the feature must stay Deprecated. Once that window has elapsed, and not before, MCP's Core Maintainers may remove the feature while they are preparing a release.

The word "may" matters. Expiry of the window makes removal possible but does not trigger it. A feature can stay in the Deprecated state indefinitely, so the earliest removal listed for a feature is a lower bound and not a promised date.

When Core Maintainers do remove a feature, the removal is written down in two places:

- `changelog.mdx`, under the standing "Removed" heading.
- The deprecated registry, `docs/specification/draft/deprecated.mdx`, which is the single list of every feature in a Deprecated or Removed state.

The terms of a deprecation are fixed by a Specification Enhancement Proposal (SEP), and altering them takes a SEP as well. Extending the timeline, shortening it through expedited removal, and restoring the feature to Active are all changes to the original deprecation or removal, and each requires a SEP.

A Removed feature has been deleted from `draft` and will be absent from the next Current revision of the specification. It stays documented in the Final revision in which it last appeared.